A translation bureau's developer copies every hostname from an old configuration file into the list of places where Claude may use a stored secret. One of those hostnames happens to be Anthropic's, and the whole request is rejected with status `400`.

Some hosts are off limits to every credential, Anthropic's own among them. The Claude Tag API, a beta available to Claude Enterprise organizations only, reports this as `credential_host_not_allowed` when a request to change a Bundle's credentials covers such a host. The start of the message shows which field holds it, either `allowed_hosts` or `auth.token_endpoint`:

```text
{allowed_hosts or auth.token_endpoint}: includes a host that no credential may reach
```

The fix is to drop the host. The developer removes it from the named field and sends the request with the remaining hosts.